Claude Opus 5.6 is one of the Claude models that require data sharing on Google Cloud's Agent Platform, unless the organization's Google Cloud project is approved to use them with zero data retention. Data sharing gives Anthropic access to users' prompts to the model and to its responses. This matters for Claude Desktop on third-party (3P), the mode that routes Claude Desktop inference through a provider the organization configures, because on this provider it otherwise sends no user data, prompts, or completions to Anthropic.